# Refactoring note: one HTML partial for both Claude buttons

Our templates held two nearly identical blocks of markup, one for the Claude sign-in button and one for the Claude Linked billing button. Both come from Claude Platform OAuth, which is in beta, so its behavior can change and it might not be suitable for production use. Because the two buttons share a design, and Anthropic's sample HTML for them varies only in the `href` and the visible words, we merged the blocks into one partial with two slots.

```html
<a class="claude-button" href="ROUTE">
  <svg xmlns="http://www.w3.org/2000/svg" viewBox="0 0 24 24" width="20" height="20" aria-hidden="true">
    <path fill="#D97757" d="FULL_LOGO_PATH_DATA"/>
  </svg>
  WORDS
</a>
```

`ROUTE` and `WORDS` are our placeholders for the slots. `FULL_LOGO_PATH_DATA` stands for the long `d` value, which we copied unchanged from Anthropic's sample and omit here for length.

| Slot | Sign-in button | Linked billing button |
|---|---|---|
| `ROUTE` | `/auth/claude` | `/claude/billing/link` |
| `WORDS` | Sign in with Claude | Link your Claude organization |

Everything outside the slots is fixed in the partial. The outer element is an anchor carrying the class `claude-button`. Its first child is the inline logo, a single path filled with `#D97757` on a `0 0 24 24` view box and drawn at 20 by 20 with `aria-hidden="true"`. The label follows the logo.

Two constraints went into the partial's comments. First, `ROUTE` is a path on our own back end, as in the samples, where neither link goes directly to Anthropic: one route starts the sign-in, and the other starts the Linked billing approval. Second, the markup depends on the Claude button CSS, so any page that renders the partial must also load those rules.